**My script resolves the tunnel image digests by querying the registry and then feeds them to cosign. All green. Good enough?**

A green result there doesn't show that you have the release you meant to deploy, because older signed releases of the Claude Enterprise MCP tunnel pass the signature check too. Change where the script's inputs come from.

Take four values from the MCP tunnel releases page rather than the registry: the chart version, plus the digests for the chart, `tunnel-gateway` and `tunnel-client`. Every digest begins with `sha256:`. Use those values in the cosign commands and in later steps, such as building images that include a forward proxy's certificate authority (CA).